Streaming hands a customer the reply from a Claude support chatbot progressively, so the first sentences can be read while later ones are still being generated. The technique suits situations where responses are potentially lengthy, such as a detailed explanation of car insurance coverage. Its target is the perceived response time, meaning how long the wait feels to the person in the chat. By shortening that felt delay, streaming can improve both user engagement and satisfaction.